The `calculator` tool used as the example in the Claude Cookbook "Tool evaluation" recipe (Python, September 2025) takes one parameter, `expression`, and its schema contains no tool description. In the sample report, the evaluating agents (the recipe's loop is set to `claude-sonnet-4-6`) flagged this gap repeatedly. The mortgage task's feedback called the description completely absent and said this made it difficult to understand which types of expressions are supported.